**Changing a service account's workspace membership**

Modifying how a service account belongs to a workspace is done in the Claude API with a POST aimed at that specific member. The trailing `{service_account_id}` segment is what separates this path from the one used to create a member.

```
POST /v1/organizations/workspaces/{workspace_id}/service_accounts/{service_account_id}
```

The credential must be an OAuth access token scoped to `org:admin`, since the endpoint does not accept Admin API keys. Its name is Update Service Account Workspace Member.